A compiler that cannot find the stream response type in a Claude API Java project is often a sign that the import path lacks its `http` segment. The Java SDK puts its JSON types directly in `com.anthropic.core`, namely `JsonSchemaLocalValidation`, `JsonField` and `JsonValue`, but places the stream type one level deeper. The correct fully qualified name is `com.anthropic.core.http.StreamResponse`.

```java
import com.anthropic.core.JsonValue;            // directly in core
import com.anthropic.core.http.StreamResponse;  // in core.http
```